**Claude Code CLI compared with the Claude Agent SDK**

The Claude Code CLI is the terminal interface to Claude Code, and it is built for daily interactive use. It suits interactive development and one-off tasks run from a terminal. For that kind of work, choose it over the Claude Agent SDK, which is a library meant for embedding Claude Code's agent in your own Python or TypeScript application.